The example `calculator` tool in the Claude Cookbook "Tool evaluation" recipe (Python, September 2025) handles scientific notation correctly in its `expression` parameter. In the sample report's photon energy task, the formula E = hc/λ for a 550 nanometer wavelength was sent as the expression below, and the tool returned 3.614181818181818e-19. The final answer of `3.61e-19` matched the expected response.

```python
6.626e-34 * 3e8 / (550e-9)
```